**Q: I'm getting a 404 from `ant apply` while provisioning the CopilotKit finance assistant demo. My hunch is that this is about what our org has access to. Is that the likely reading?**

Your hunch is correct. For the copilot-kit-ag-ui quickstart in anthropics/claude-quickstarts, a 403 or a 404 from `ant apply` has two listed causes, and both are properties of the org. One is that the org lacks access to the Managed Agents beta. The other is that the model is unavailable under the org's data retention policy.

The second cause matters here because the demo's `financial-assistant` agent runs on `claude-fable-5`, which needs 30-day data retention and is not available under zero data retention. Check both the beta access and the retention policy before running `ant apply agents environments` again.